Configuring the Anthropic SDK's Microsoft Foundry client from the environment means defining a key and a destination, which the client then picks up automatically. Put the key in `ANTHROPIC_FOUNDRY_API_KEY`. For the destination, set `ANTHROPIC_FOUNDRY_RESOURCE` to the resource name (for example, `example-resource`). All SDKs other than C# can take the complete base URL in place of that name, for example `https://example-resource.services.ai.azure.com/anthropic/`, and the variable for it is `ANTHROPIC_FOUNDRY_BASE_URL`.